**Q: I gave my Claude agent a very long list of tools, and the descriptions alone take up a lot of the context window. Will tool-result clearing fix that?**

Clearing targets a different source of bloat. Tool-result clearing drops old, re-fetchable results, meaning the output that piles up after tools are called. Your tokens are going to tool definitions, and the feature for that is tool search, which trims tool-definition bloat when an agent has many tools.

It helps to keep the tool-related features apart by what they reduce. Tool search addresses definitions. Clearing removes results after they have entered context. Programmatic tool calling (PTC) runs tools inside a model-authored program so that large results never enter the context. For a large tool list, tool search is the match.